Progressive disclosure is the loading approach behind Claude's Agent Skills. Claude takes in a Skill's information in stages, as each piece is needed, instead of spending context on everything upfront. The filesystem-based architecture of Skills is what allows this. A Skill can hold three types of content (metadata, instructions, and resources and code), and each type loads at a different time.